Marisol maintains a small design-system library, and her team expects every pull request to start as a draft and to use the repository's template with its accessibility checklist. She still wants Claude to review the change and follow up on feedback.

Claude Code's `/ship` command can open a pull request for her, but drafts, forks, pull request templates, and cases where `/ship` doesn't push are meant to be opened by hand. Marisol commits her work on a branch other than the default branch and pushes it from her shell:

```bash
git push -u origin <branch>
```

Next she opens the draft on her code host and fills in the template. Back at the Claude Code prompt, she types `/ship`, which gives her a review followed by a watch, Claude's ongoing work on checks and comments. If Claude had already reviewed the change, she would type `/steward` instead.